**Q: How do I freeze our GitHub plugin marketplace so Claude Desktop users stay on the current version?**

Turn off Sync automatically for that marketplace in Setup. Claude Desktop v20.24353.0 (2027-01-05) added this switch for `github` and `git` sources in the managed setting `allowedPluginMarketplaces`. Turned off, it kept users on the marketplace's current commit and stored the branch or tag for later updates in `syncRef`. Only Setup reads `syncRef`.

The freeze doesn't cover everything that the marketplace lists. Plugins that come from other repositories stay on a version only if they have a `sha`, so check those entries if you want every plugin to stay put.